An on-call alert, or page, can fire on a service that did not cause the trouble. Two services on one database affect each other, since heavy load from one degrades the other, so a paged service with no deploy of its own is very often suffering from its database neighbour. The recommended step is to look at the shared database's metrics before assigning blame. This lesson comes from `memory-seed/service-map.md`, the sample service map in the "Ship Your First Managed Agent" workshop in anthropics/cwc-workshops, where the fictional checkout and cart services both run on `db-primary`.